"Quantify" is the first format check in the handoff report template of the `oncall-handoff` skill, which belongs to the claude-tag-oncall plugin in anthropics/claude-tag-plugins. It tells the writer to replace qualitative words with the figure and its time window, and to link that figure to where it came from. The template's impact line for an incident has this shape: `<number>` `<unit>` over `<window>` (`<% of what>`).